`resources` is REQUIRED on every skill entry in the MCP Skills Extension (SEP-2640, Final, created 2026-04-23). It takes one of two forms: an array of `{uri, digest, size}` triples for `SKILL.md` and every supporting file, or the string `"dynamic"`. The array is the unit of content that a host verifies and that a user's approval binds to. An entry that lacks `resources`, or gives it any other value, is invalid, and hosts MUST NOT load it.

```json
"resources": [
  {
    "uri": "skill://git-workflow/SKILL.md",
    "digest": "sha256:a1b2c3d4...",
    "size": 2314
  }
]
```